Where is the choice of models widest when an application needs to adjust effort between turns? The largest set holds three Opus versions (5.6, 5.5 and 5), two Sonnet versions (5.6 and 5.5), Haiku 5.5, and versions 5.2 and 5.1 of both Fable and Mythos, ten Claude models in all. That set supports per-message effort, in beta for the Messages API, on the Claude API, on both the Google managed and Anthropic managed forms of Claude Models on Google Cloud, and on Microsoft Foundry when hosted on Anthropic.